**Stopping force pushes in Claude Code with a mod**

To keep Claude from force-pushing, a Claude Code mod can test each shell command before it runs and return a refusal on a match. Monitor calls watching a WebSocket have no command, so the test falls back to an empty string. Be aware that the pattern catches `--force` only and misses variants like `git push -f`. The check lives in a hook on the `tool.call` event, matched to Bash and Monitor:

```javascript
on('tool.call', { tool: ['Bash', 'Monitor'] }, async ($, e, next) => {
  // '' stands in when a Monitor call has no command
  if (/git push .*--force/.test(e.command ?? '')) {
    return { deny: 'Force pushes are not allowed in this repository. Push to a new branch instead.' }
  }
  return next(e)
})
```